**One skill, several levels of strictness**

A single skill usually has some portions that can be loose and others that must be exact. In Agent Skills, an author decides separately for each portion how prescriptive to be, using the fragility of the work as the guide. A code review can tolerate variation, while a database migration needs a fixed command. The rule behind this is "match specificity to fragility," and it belongs to the broader practice known as calibrating control.